Priyanka runs IT for an asset manager. She pushed a configuration fix for the Claude Office add-in on Monday, and the analysts need it before their Wednesday review. Updates to an add-in deployed through M365 Admin Center can take up to 72 hours to reach users, and that is too long for her.

The debug command of Anthropic's claude-for-msft-365-install plugin describes a "nuclear option" for this case: redeploying with a fresh `<Id>`, the UUID that identifies the add-in in its manifest. A new `<Id>` forces Admin Center and every client to treat the add-in as brand new. It then falls under the 24-hour fresh-deploy SLA and is usually much faster.

Priyanka edits `manifest.xml`, replaces the text inside `<Id>` with a new UUID, and re-uploads the file. On macOS or Linux she generates the UUID with `uuidgen`, and in PowerShell with `[guid]::NewGuid()`.